A root hash of the wrong length is enough to fail a checkpoint from Anthropic's beta Access Transparency transparency log: anything other than 32 bytes means the checkpoint is not a well-formed signed note. Two other defects have the same effect, namely an origin that is not your organization's and a missing or invalid signature from any key built into your verifier release. In each of these situations `axt-verify` reports a verification failure by exiting with status `1`.